Copying sample paths into a dairy cooperative's milk-quality agent, a developer assumes that files will appear in `/workspace`. They show up in whatever folder she launched the process from.

A self-hosted worker for Claude Managed Agents (beta on the Claude API and Claude Platform on AWS) uses the current directory by default. `/workspace` is the working directory in the self-hosted samples and the place where Anthropic's cloud sandboxes keep skills and repositories, but the worker doesn't pick it automatically. Set it with `--workdir` on the `ant` CLI, or `workdir` in an SDK worker (`Workdir` in Go):

```bash
ant beta:worker poll --workdir /workspace
```

The `--workdir` directory has to exist before the worker starts. If she prefers another working directory, she also needs to update the agent's system prompt so that Claude can locate the skill files.